**Test plan: a client for the Compliance API local session endpoints**

These cases exercise a client that reads local sessions (Claude sessions on users' machines) for a Claude Enterprise organization, using a Compliance Access Key with the `read:compliance_user_data` scope.

**Parsing**

1. *Missing email.* Supply `"email_address": null`. The client must attribute the session by `user.id`, which is always set and survives account deletion. The email is `null` for deleted accounts and for users who are no longer members of an organization the key can read.
2. *No workspace.* Supply `"workspace_id": null`, which marks a session not associated with a workspace.
3. *Known products.* Feed each `product_surface` value: `cowork`, `claude_code`, `claude_science`, `claude_in_chrome`, bare `office_agents`, and the `office_agents/` forms ending in `excel`, `powerpoint`, `word`, `outlook`, `google_docs`, `google_sheets`, and `google_slides`. Also feed `null`, which means the product was not recorded.
4. *Future data.* An unrecognized `product_surface` passes through unchanged, and an unexpected field is ignored.

**Single retrieval: `GET /v1/compliance/apps/sessions/local/{session_id}`**

5. The body parses as a bare session object, the same shape as a list item, with no envelope and no transcript.
6. A malformed ID yields 400 Bad Request.
7. A 404 is logged without a guessed cause. It can mean that the session is outside the key's readable organizations, does not exist, has zero data retention in effect, or has fully aged past retention.

**Polling**

8. Assert that `updated_at.gte` is a few minutes earlier than the previous run's start. An equal value must fail the test, because it silently and permanently loses any session whose final call was still indexing.
9. Return one session in two consecutive windows. Expect one stored session, a re-fetched transcript, and messages unique by `id`.